**Q: I assumed the recommended way to let a plugin command use my MCP server is one wildcard in `allowed-tools` that covers every tool. True?**

That is the pattern the guidance warns against. The mcp-integration skill in the plugin-dev plugin recommends pre-allowing specific Model Context Protocol (MCP) tools in a Claude Code plugin's commands, and it puts pre-allowing all tools with wildcards among its don'ts. Under permission scoping, it says to pre-allow only the necessary tools. The recommended form names each tool in the command's `allowed-tools` field:

```markdown
allowed-tools: [
  "mcp__plugin_api_server__read_data",
  "mcp__plugin_api_server__create_item"
]
```

The form that the skill marks as wrong is the wildcard:

```markdown
allowed-tools: ["mcp__plugin_api_server__*"]
```